Before approving a new tool for his engineering group, a team manager likes to know exactly what gets added. A developer has asked for the GitBook plugin from the Claude Marketplace, and the manager wants an inventory of its parts.

The plugin's listing names eight items. One is a connector called Gitbook, which connects to mcp.gitbook.com. The other seven are skills, each covering one kind of task:

- build-integration
- configure-site
- cr-create
- cr-review
- document-code-change
- write-docs
- write-openapi

Among these, cr-create and cr-review both work with GitBook change requests through the GitBook MCP server, one for authoring and one for reviewing. The manager's note to the developer can therefore read: one connector pointing at mcp.gitbook.com, plus seven skills, all bundled in the GitBook plugin.